An architect designing a warehouse operations agent wants its scripts to execute inside the company network and its tool servers to stay there too. She assumes that one setting handles both.

Claude Managed Agents (beta) treats these as two independent features. A self-hosted sandbox decides where the agent's code runs: a worker process on her infrastructure executes the tool calls while Anthropic keeps running the agent. MCP tunnels decide how Anthropic reaches the MCP servers inside her network. Because the two are independent, each can be used alone: a session in Anthropic's cloud sandboxes can use a tunnel, and a self-hosted session can call public MCP servers. Her goal covers execution and tool access alike, so she uses both, a `self_hosted` environment for the code and a tunnel for the private MCP servers.